**Enterprise Managed Auth with lazy authentication**

Enterprise Managed Auth changes how Claude handles a refusal from a lazy-authentication connector, one whose MCP server asks for sign-in only when a protected tool is called. If the user's organization has Enterprise Managed Auth configured for that connector, the refusal of a protected tool call triggers a silent token exchange instead of the inline **Connect** card. Claude retries the tool call automatically, and the user sees no prompt.